`start_tests` handles Claude's calls to the slow `run_tests` tool in Anthropic's Python async tool loop example for the Messages API. It first checks that `package` is a string and returns a failed result if it isn't. With valid input, it stores the package name, submits the job to `executor`, a `ThreadPoolExecutor`, and answers with a running result, meaning that the work has started in the background.

```python
def start_tests(
    tool_use_id: str, tool_input: dict[str, object]
) -> ToolResultBlockParam:
    package = tool_input.get("package")
    if not isinstance(package, str):
        return {
            "type": "tool_result",
            "tool_use_id": tool_use_id,
            "content": "Missing input: package",
            "status": "failed",
        }
    packages[tool_use_id] = package
    running[tool_use_id] = executor.submit(run_tests, package)
    return {
        "type": "tool_result",
        "tool_use_id": tool_use_id,
        "content": f"Started the tests of {package}. They are still running.",
        "status": "running",
    }
```